A Claude Team plan purchased directly on the web can produce four types of billing documents. Subscription invoices cover the seats on the plan at the start of each billing cycle. Seat change invoices cover members added or seats upgraded partway through a cycle. Usage credit receipts record each usage credit purchase, if the organization has enabled usage credits. Credit notes are issued when Anthropic refunds part of an invoice after issuing it, and each one references the original invoice.